**Glossary for securing tools in Claude Managed Agents (beta)**

**Agent toolset.** The built-in tool bundle with type `agent_toolset_20260401`. Left unrestricted, it enables eight tools. `bash` runs any command, requests to allowed hosts included. `write` and `edit` change sandbox files, and `read`, `glob` and `grep` read them. `web_fetch` and `web_search` return pages and search results through Anthropic's servers.

**Untrusted input.** Text that someone outside your team can write. The obvious cases are webpages, search results, support tickets, emails, uploads and repository files. Three less obvious cases also count: MCP server results, custom tool results that carry outside text, and end-user messages that your application relays.

**Powerful tool.** One of `bash`, `write`, `edit`, `web_fetch` or `web_search`, an MCP or custom tool that writes or sends data, or any tool that uses a credential. Untrusted input can tell an agent to use a powerful tool it holds, so review an agent's tools and credentials whenever it reads such text.

**Permission policy.** The per-tool setting that decides whether the server allows a call (`always_allow`), holds it for your approval (`always_ask`) or evaluates it (`auto`). The right choice depends on how far a misled call can reach. Take a support agent whose `web_fetch` has `"allowed_domains": ["help.example.com"]`. A ticket that steers its `write` or `web_fetch` tool can only change sandbox files or open help center pages, so both tools use `auto` and neither needs `always_ask`.

**Memory store access.** Either `read_write`, the default, or `read_only`. Later sessions read saved text as trusted memory. For an agent that reads any untrusted input, attach the store as `read_only` unless the agent must write.